**Limiting Claude Code to organization and built-in mods**

By default, the built-in guard in Claude Code lets mods that users bring run, mods being plugins that execute code inside Claude Code. An organization can narrow this so that two groups alone run their hooks: mods that count as the organization's, and mods built into Claude Code. Anything else is refused, whether a user installed it or pointed to it with `--plugin-dir`. The switch sits on the guard, the policy mod that Claude Code loads before users' mods, and is called `allowManagedModsOnly`. Managed settings turn it on:

```json
{
  "pluginConfigs": {
    "cc-plugin-sec-default@builtin": {
      "options": { "allowManagedModsOnly": true }
    }
  }
}
```